**I'm logged in to Claude Code, yet Remote Control says `ANTHROPIC_API_KEY is set, so this session is using API-key auth`. Can't it just use my key?**

It can't, because Remote Control doesn't support API keys. When you're signed in but a key or token is in use, Claude Code prints `Remote Control requires claude.ai subscription auth.` and then names the credential: `ANTHROPIC_API_KEY`, `ANTHROPIC_AUTH_TOKEN`, or an `apiKeyHelper` setting. Run `claude auth login` in your shell, then remove whatever the message named:

- For `ANTHROPIC_API_KEY` or `ANTHROPIC_AUTH_TOKEN`, delete it wherever it's set, whether in your shell environment or in the `env` block of a settings file.
- For `apiKeyHelper`, remove that setting.

Restart Claude Code afterward.